An admin page for a hotel booking platform needs a dropdown of the setups its agents can run in, plus a detail view for whichever one is picked. At present those IDs live in a shared spreadsheet that nobody keeps current.

In Claude Managed Agents these setups are environments: each is created with a name and a `config`, has an ID beginning `env_`, and is passed to a session as `environmentID`. The Claude PHP SDK exposes two beta calls that replace the spreadsheet:

```php
// Fill the dropdown
$environments = $client->beta->environments->list();

// Show the chosen one
$env = $client->beta->environments->retrieve($environment->id);
```

`list()` is called with no arguments and returns the environments. `retrieve()` takes one environment's ID and fetches that environment alone, which suits the detail view.